**Checking Edge when the Claude in Chrome extension won't connect**

Microsoft Edge works with Claude Code's Chrome integration, and a connection that keeps failing after a reconnect and a restart calls for a look at Edge's native messaging host setup. On Linux the folder is `~/.config/microsoft-edge/NativeMessagingHosts/`; on macOS it is `~/Library/Application Support/Microsoft Edge/NativeMessagingHosts/`. Windows keeps the entry in the registry at `HKCU\Software\Microsoft\Edge\NativeMessagingHosts\`. Inside the Linux or macOS folder, the configuration file Claude Code installs is called `com.anthropic.claude_code_browser_extension.json`.